**How `fallbacks: "default"` filters models for async tools**

`fallbacks: "default"` behaves selectively when a Claude Messages API request uses async tools, meaning it has the wait tool, a running result, or a late result.

```json
{ "fallbacks": "default" }
```

The API skips any fallback model that doesn't support async tools. Skipping can leave the refusal's category with no fallback model, and in that case the refusal stands.